**Can Claude log my sales calls in Salesforce for me?**

*I hate entering calls into Salesforce at the end of the day. Is there a Claude product that does this?*

Claude in Chrome, Anthropic's browser extension, handles this workflow. It reads your Google Calendar, finds each meeting's attendees among your Salesforce contacts, and drafts an activity log for every call. The work is split: Claude does the cross-referencing between calendar and CRM and the formatting, while you supply notes on what was actually discussed, which is the context that makes a log useful. You then review everything before Claude creates the records in Salesforce. The extension is available to users on paid plans.